**Knowing when a Zoom Layers app may start drawing**

An app built on the Zoom Apps SDK Layers API needs a sign that its rendering context is ready before it calls `drawParticipant`, `drawImage` or `drawWebView`. In camera mode this also means knowing that CEF (Chromium Embedded Framework) has finished initializing. For both, the Zoom plugin's Layers API reference points to one event, which it describes as the best indicator of CEF readiness: `onRenderedAppOpened`. Draw calls placed in its listener run once it is safe to draw.

```javascript
zoomSdk.addEventListener('onRenderedAppOpened', async () => {
  await zoomSdk.drawWebView({ x: 0, y: 0, width: 1280, height: 720, zIndex: 2 });
});
```